**Getting Claude to plan before it writes**

Dmitri, a hobbyist fiction writer, has been working in rounds. He asks Claude for ideas, chooses one himself, asks for an outline, and only then requests the story about a character's hidden talent. He would like that planning to be part of one prompt.

Process steps suit this goal. They are specific steps, written into the prompt, that make Claude think through a problem systematically. Claude Academy's Claude with Amazon Bedrock course gives these four steps for such a story:

```
Write a short story about a character who discovers a hidden talent.

1. Brainstorm 3 talents that would create dramatic tension
2. Pick the most interesting talent
3. Outline a pivotal scene that reveals the talent
4. Brainstorm 3 supporting character types that could increase the impact of this discovery
```

The steps govern how Claude arrives at the story, not attributes like its word count.